Ingrid administers developer tools at a retailer whose repositories are at `acme.ghe.com`. The company doesn't run a GitHub server of its own, and the address isn't github.com either, so she can't tell which setup path lets her developers start Claude Code sessions in the cloud.

An address like hers belongs to GitHub Enterprise Cloud with data residency. To run Claude Code cloud sessions there, an Owner follows the same admin setup that is used for GitHub Enterprise Server (GHES), whose support is available for Team and Enterprise plans.

The Owner opens **Organization settings > Git providers**, finds the GitHub Enterprise section, clicks **Connect** (or **Add instance** if an instance is already connected) and selects **Set up automatically**. Where the form asks for a hostname, the Owner enters the enterprise's own hostname, in this case `acme.ghe.com`.